`ip_ranges_version` identifies a list of ranges in the Claude Admin API's IP allowlist endpoints (beta). It depends on the ranges alone, so two identical lists share a version whether the allowlist is on or off. The ranges themselves are stored in normalized form: `203.0.113.5/24` becomes `203.0.113.0/24`, a bare `203.0.113.5` becomes `203.0.113.5/32`, and `2001:DB8:0:0::/48` becomes `2001:db8::/48`. When two entries in a write are the same network, the request fails with 400 `ip_allowlist_duplicate_range`, and `ip_range` gives the network for which to keep one entry.